Checkout at an online plant nursery sometimes drags, and the Java team suspects the step in which Claude writes care instructions. They opened their monitoring tool expecting the Claude requests to show up by themselves, and found no entries for them.

The Anthropic Java SDK supports OpenTelemetry tracing, with one condition: the application has to register an OpenTelemetry tracer provider. After that, the SDK emits a span, the trace record of a single operation, for each request that it sends. So the first thing to check is whether the checkout service registers a tracer provider at all. With one in place, the team doesn't have to write a span by hand around each Claude call. Getting the spans into an observability platform is a further step, covered by Anthropic's guide "Set up OpenTelemetry with the Anthropic SDK".